# Design note: a sync service for plugin installation settings

This service keeps plugin access in line with a team's own records by calling the Plugins API for Claude Enterprise organizations. An installation setting says who can use an organization-owned plugin, either across the organization or for one group.

**One queue for each plugin.** Installation-setting writes for the same plugin go out one at a time. When several arrive together, the API can answer some with `503` and `x-should-retry: true`. The service resends those after a second or two, which is safe.

**A repeated removal may return 404.** After a `500`, a `503`, or a lost response, the service repeats a request that removes a setting or deletes a plugin. If the first request succeeded, the repeat returns `404`. The service counts that as success provided that the IDs in the request are right.

**Errors are logged with their details.** The API uses the standard Claude API error shape. When a status has several causes that call for different handling, it adds `error.details.error_code`, plus `plugin_id` or `plugin_version_id` under `details` when the cause involves one. A name conflict on an upload looks like this:

```json
{
  "type": "error",
  "error": {
    "type": "invalid_request_error",
    "message": "...",
    "details": {
      "error_code": "plugin_name_taken",
      "plugin_id": "plugin_01Hq3vX8kZcN2mB7pR4tY9wL"
    }
  },
  "request_id": "req_018EeWyXxfu5pfWkrYcMdjWG"
}
```

Each log entry keeps `request_id`, because support requests should quote it.

**String fields are open sets.** Any string value in this API might gain new values at any time, including component types, `reach`, scan fields, marketplace `source`, and error codes. The parser accepts an unrecognized value as an unknown string and does not fail. An unrecognized `error_code` is handled according to its HTTP status.